A connection to the address `mcp.superpass.me` is one of two things bundled in a Claude marketplace plugin for locating the chip in passports and ID cards. The other bundled item is `superpass-passport`, which answers questions about where the chip is and how to hold an iPhone to read it. Together, these two components make up what is included in the plugin named Superpass.